A client of the Claude Plugins API (Claude Enterprise only) may see a Plugin content scan report its `reason` as `credential-exposure` when it expected `credential_exposure`. Hyphens replace underscores in these values whenever the request carries the header `anthropic-beta: ce-plugins-2026-09-01`. Calls such as Create Plugin, `POST /v1/organizations/plugins`, work without that beta header, on the condition that they send the `anthropic-version` header.